A travel-planning app has three components that touch its agent conversations: a web server that starts and continues them, a reporting job that reads them, and a weekly job that tidies away old ones. All three share one broad AWS role, and the developer wants to split it up.

Claude Platform on AWS offers six IAM actions for sessions, under the `aws-external-anthropic` prefix:

- `CreateSession`: `POST /v1/sessions`
- `GetSession`: reads a session with its events, resources and threads
- `ListSessions`: `GET /v1/sessions`
- `UpdateSession`: `POST /v1/sessions/{id}` and writes to events, resources and threads
- `ArchiveSession`: `POST /v1/sessions/{id}/archive`
- `DeleteSession`: `DELETE /v1/sessions/{id}`

The web server takes `CreateSession`, `UpdateSession` and `GetSession`. Reporting takes `ListSessions` and `GetSession`. The tidying job takes `ListSessions` along with `ArchiveSession` or `DeleteSession`, depending on which route it calls.